**Troubleshooting: a skill, hook or plugin is missing in Claude Code**

**Symptom.** A skill, agent, hook, MCP server or plugin that you expected isn't available in a Claude Code session. Several settings can produce this on purpose.

**Check 1: an organization-level block.** If the missing item is defined in user or project sources, ask your administrator about `strictPluginOnlyCustomization`. It blocks skills, agents, hooks and MCP servers from those sources. A gap in just one category points to a sub-key:

- hooks: `strictPluginOnlyCustomization.hooks`
- MCP servers: `strictPluginOnlyCustomization.mcp`
- skills: `strictPluginOnlyCustomization.skills`
- agents: `strictPluginOnlyCustomization.agents`

These keys work only in managed settings, the settings your organization deploys, so you won't find an effective copy in your own files.

**Check 2: claude.ai sync.** If the item is enabled on your claude.ai account and you are in a terminal session, look for two keys. `syncClaudeAiPlugins` can stop the account's enabled plugins from loading and stop new ones from downloading. `syncClaudeAiSkills` can stop the account's enabled skills from downloading. Search `~/.claude/settings.json` and `.claude/settings.local.json`, and ask about managed settings. The project file `.claude/settings.json` is outside the scope of both keys.

**Check 3: WSL.** If you run Claude Code under WSL, the policy in force may come from Windows. The managed-only key `wslInheritsWindowsSettings` makes WSL read managed settings from the Windows policy chain. When it is in use, have the administrator inspect the Windows policy for the keys named in the first two checks.